**Q: I remember the Claude Agent SDK for TypeScript giving me nothing but "process exited with code 1" when a run failed. Is debugging still that opaque?**

That behavior changed in version 0.2.75. When the Claude Code subprocess returns an error result, the SDK began surfacing the actual error text instead of the generic "process exited with code 1" message.

An earlier release helps with a related question, which is why the model stopped generating. Version 0.2.31 of the Claude Agent SDK for TypeScript added a `stop_reason` field to both result types, `SDKResultSuccess` and `SDKResultError`, so the reason is available for successful runs and failed ones alike. Version 0.2.75 or later includes both improvements.